Saving a bookmark at the last event read and continuing from there can skip something. In a Claude Managed Agents session with async tools (beta, header `managed-agents-2026-04-01`), an event may turn readable only after its successor already has. A reconnecting client that wants every call still waiting on it therefore lists the threads and then lists each thread's events from the start.